**Tightening the rules of a cached chat without losing the cache**

A writing assistant built on Claude Opus 5.6 has a long, cached conversation, and its operator now wants British spelling enforced. Rewriting the top-level `system` field would alter the start of the prompt and miss the prompt cache. Adding the rule after the latest turn leaves the earlier history intact, so the cached prefix is reused and just the new text is processed fresh. To give that appended rule operator-level authority, send it in the Messages API as a mid-conversation system message, an entry in `messages` with `role` set to `"system"`.